On Thursday, Ingrid reworded the instructions for her bike-share app's error-report agent. Friday morning there is no report, and the run is sitting still as though waiting for someone to say yes. She uses the Sentry triage quickstart for Claude Managed Agents from anthropics/claude-quickstarts.

The quickstart's README warns about this case. A scheduled run has no one to answer an `always_ask` prompt, so a tool permission that drifts back to the platform default parks the session instead of writing the report.

Its advice is a check after each update. Once `ant apply` publishes a new agent version, Ingrid opens the Managed Agents Console and confirms that the four Sentry MCP tools are still enabled with **always allow** and that the rest remain disabled. The four are `search_issues`, `search_events`, `get_sentry_resource` and `analyze_issue_with_seer`.